Deleting a customer-managed key (CMEK) is a different act from revoking or disabling it, because deletion can't be undone. The CMEK is the key in your own key management service that Anthropic uses to encrypt your Claude Platform data. Since attaching it to a workspace is also permanent, Anthropic recommends learning three things first: what revoking or disabling the key does, what the key encrypts, and which features the key turns off.